**Does the @ thing in Claude Code only take single files? I want it to look at a whole folder.**

It takes directories too. An @-mention points Claude at a path in your project, and that path can be a folder or a file. For a folder, you could point Claude at `@src/components/` and ask which components are missing tests:

```
Which components in @src/components/ are missing tests?
```

A single file works the same way, with the path placed inside an ordinary sentence:

```
The test in @tests/scheduler.test.ts is flaky — figure out why.
```

Mention the directory when your question covers a group of files, and mention the file when you already know which one has the problem.